Kofi's compact keyboard hides PageUp, PageDown, Home and End behind a function layer, so the frontend developer gave Claude Code's lists his own keys in `~/.claude/keybindings.json`:

```json
{
  "bindings": [
    {
      "context": "Select",
      "bindings": {
        "ctrl+u": "select:pageUp",
        "ctrl+f": "select:pageDown",
        "ctrl+a": "select:first",
        "ctrl+e": "select:last"
      }
    }
  ]
}
```

He wants to know where they take effect. The `Select` context covers generic list components, but lists differ in which bindings they apply. In list panels such as `/skills`, `/mcp` and `/tasks`, Claude Code applies all four of his bindings. In most other lists, `select:first` and `select:last` apply, and the PageUp and PageDown keys page through the options, so he still needs the function layer there.

Older versions differ: those other lists ignored `select:first` and `select:last` before v2.1.280, and the `/mcp` tool list used fixed paging keys before v2.1.283.